**Resolve MCP resource links before converting them for the Claude API**

An application that manages its own Model Context Protocol (MCP) client should use that client to resolve any resource links before handing values to the Anthropic SDK's conversion helpers. An unresolved link is one of the inputs that can make the conversion fail, along with content types and MIME types that the Claude API doesn't support. The failure surfaces as `UnsupportedMCPValueError`. Go reports it as `UnsupportedValueError`, while Java and C# use `AnthropicInvalidDataException`.